**Import and builder call for the memory tool**

Q: My IDE's autocomplete isn't helping much here. I'd like to give Claude the memory tool in a small Java app I'm building on weekends. What do I import, and does the builder need any settings?

A: Import `MemoryTool20250818` from `com.anthropic.models.messages`, the non-beta package of the Claude API Java SDK. The memory tool is not a beta feature, so the request goes out through `client.messages()` with the non-beta `MessageCreateParams`. You add the tool with an empty builder, calling `build()` right after `builder()`:

```java
import com.anthropic.models.messages.MemoryTool20250818;

// On the request builder
.addTool(MemoryTool20250818.builder().build())
```